**After downloading an eligibility list file through the Claude API beta, I'm supposed to check its size and hash against the version record. Is that so?**

Yes. Compare your copy's length with the version's `file.size_bytes` and its SHA-256 with `file.sha256`. If either one differs, download the file again.

Two endpoints are involved. Get Eligibility List reads one version of an eligibility list, and Download Eligibility List fetches that version's file from the same path with `/content` added:

```
GET /v1/user_profiles/eligibility_lists/{eligibility_list_id}
GET /v1/user_profiles/eligibility_lists/{eligibility_list_id}/content
```

Both can be called only by platforms that Anthropic has approved for this.